# Design Note: Why Our Code Evaluation Uses Two Graders and One Score

**Context.** Our prompt asks Claude, through the Claude API, to produce Python, JSON or regex output. The evaluation harness is written in Python.

**Problem.** Asking whether a response makes sense is not a sufficient test for generated code. We also need to know that the output is syntactically valid and comes in the correct format. Code-based grading supplies that check by running the output through a parser.

**Division of work.** A parser settles syntax, but it is not the tool for Task Following, the criterion that asks whether the response addresses the request directly and accurately. That criterion belongs to the model grader, where a model assesses the response. We keep both graders because their combination is what makes the evaluation comprehensive.

**Combining the results.** We start with the simple approach from Claude Academy's Building with the Claude API course, a plain average computed in `run_test_case`, the function that processes one dataset entry. `grade_by_model` returns the model grader's result, from which we read `"score"`, and `grade_syntax` returns the code grader's score.

```python
model_grade = grade_by_model(test_case, output)
model_score = model_grade["score"]
syntax_score = grade_syntax(output, test_case)

score = (model_score + syntax_score) / 2
```

**Weighting.** Dividing the sum by 2 counts content quality and technical correctness equally. The equal split is a starting choice and can be changed to suit the use case. If the output is loaded straight into another program, we could give `syntax_score` the larger share. If a developer reads and edits every result before using it, we could favor `model_score`.